**Our MCP client handles `toolChoice` during sampling. Is an empty `sampling` object enough to tell servers that?**

No. In Model Context Protocol (MCP) version 2026-07-28, `{ "sampling": {} }` in `ClientCapabilities` declares only minimum baseline support for sampling from an LLM. Support for tool use, meaning the `tools` and `toolChoice` parameters, is declared with the optional `tools` sub-field:

```json
{
  "sampling": {
    "tools": {}
  }
}
```

That one sub-field covers both parameters, and the schema defines no separate `toolChoice` entry in the capability. One caution before you build further on it: the whole `sampling` capability, `tools` sub-field included, is deprecated as of 2026-07-28 (SEP-2577), and it remains in the specification for at least twelve months.